Harm at machine speed is the risk when an AI agent has been manipulated, and it stems from the same efficiency that makes agents useful. A research agent might go from web search to synthesis to a finished report while no person reviews the work, because agents do not need a human to start or approve every step. This consideration appears in Anthropic's guide "Zero Trust for AI Agents."